Monday's pipeline run for a ferry-timetable app used a different release of the Anthropic CLI, `ant`, than Friday's, although nobody had edited the CI file. The install step is the standard one-line script, and the team wants every run to use the same release.

By default, that script fetches the latest release, which explains the change. To pin a version, end the command with `sh -s X.Y.Z`, replacing `X.Y.Z` with the release number:

```sh
# Latest release; run again to upgrade
curl -fsSL https://platform.claude.com/install/ant.sh | sh

# Pinned release
curl -fsSL https://platform.claude.com/install/ant.sh | sh -s X.Y.Z
```

The pinned form goes in the CI file, where the number changes only when someone edits it. On their own machines, developers can keep the first form, since running it again upgrades the CLI. The script works on Linux, WSL and macOS without sudo.